**Four Questions That Decide What a Claude Code Transcript Holds**

The Compliance API returns session transcripts through two endpoint families: local session endpoints, for sessions on users' machines, and remote session endpoints, for certain sessions in the cloud. Whether a piece of Claude Code work shows up depends on four questions.

*How did the session authenticate, and where did it run?* A session authenticated with a Claude Console Developer API key is not captured. Neither is one run through a third-party cloud platform, meaning Amazon Bedrock, Google Cloud, or Microsoft Foundry. Claude Code cloud sessions run on cloud infrastructure instead of the user's machine, and they are left out too, including cloud scheduled tasks (formerly routines). The exception is a cloud session that belongs to a project in the new projects experience, whose coverage is in beta.

*Which data settings apply?* Any session for which zero data retention is in effect is excluded. With HIPAA readiness enabled, an organization receives local session data for only two products, Cowork and Claude Code, and that data is stored for 30 days.

*Did the activity reach the Claude API?* Capture of a local session happens only as its requests arrive at the Claude API. Anything that stays on the device and never travels to the API is missing from the transcript, which shows what Claude was asked to do and what it returned.

*What kind of content is it?* User prompts, assistant text, and tool calls and results are included. Thinking blocks and tool definitions are absent from every transcript, whether local or remote.